An infrastructure engineer routed desktop coding sessions through her company's wrapper script. Sessions open, but replies fail, and she has also noticed users switching the option off.

She enabled `claudeCodeProcessWrapperEnabled` in Claude Desktop on 3P (third-party deployments), which starts Claude Code through the corporate launcher named by `processWrapper` in Claude Code's managed settings. Replies can fail when that launcher mishandles credentials. It should supply one, for example `ANTHROPIC_AUTH_TOKEN`, and it should either keep `ANTHROPIC_BASE_URL` as it is or set it to the gateway's URL.

To stop users from changing the key, she sets it in the MDM profile and also on any bootstrap server that the profile names. If the profile holds more than app-behavior keys, it needs `disableDeploymentModeChooser` too.